**Decision guide: three Zoom webhook symptoms and where to look**

The webhooks runbook in the Zoom plugin, a partner-built plugin in Anthropic's knowledge-work-plugins repository, includes a fast decision tree that maps three symptoms to two likely causes each. This guide pairs each branch with the runbook's matching check.

**No events are received.** Either the endpoint is unreachable or the subscription is wrong. For the first cause, confirm that the endpoint is public, uses HTTPS and can be reached from Zoom, and that any reverse proxy sends requests to the correct service path. For the second, open the app config, make sure that Feature/Event subscriptions are enabled, and check that the required event types were selected and saved.

**The response is a 401 invalid signature.** The runbook points to a raw body mismatch or a secret mismatch. A raw body mismatch means that the text used for verification is no longer the original bytes of the request, as happens after pretty-printing or re-stringifying. Look for code that parses the JSON and serializes it again to produce signature material, a practice that the runbook warns against.

**Events are duplicated.** The causes listed are missing idempotency, meaning that the handler is not safe to run twice, and delayed responses. The runbook says to treat webhook delivery as at-least-once, so the same event may arrive more than one time. Deduplicate by event ID, timestamp or resource key before any side effects take place, and keep handlers safe to re-run.